The `auth` object in a Claude Tag API credential update carries the secret, and the secret that you send replaces the stored one. The API is in beta and available only to Claude Enterprise organizations. What counts as the secret depends on the credential's type:

| Type | Secret to send in `auth` |
| --- | --- |
| `bearer` | `headers` with every header and its value |
| `basic` | `username` and `password` |
| `gcp_service_account_key` | `key` |
| `oauth2_jwt_bearer` | `private_key` |